**One refused plugin cancels a Claude Tag Bundle update**

Send three new plugins to a Bundle, and a single refusal means none of the update is saved. Plugins already in the Bundle skip the checks, which apply only to new additions. In an organization with restricted changes, every addition might be impossible. When a new plugin misses one of the conditions for adding, Update Bundle Plugins in the beta Claude Tag API (Claude Enterprise only) responds with `400` and the code `plugin_not_available`.